With interleaved extended thinking on Claude Platform, `budget_tokens` covers all the thinking blocks of one assistant turn. Interleaving means that Claude thinks between tool calls, which extended thinking (deprecated) does only with the `interleaved-thinking-2025-05-14` beta. Because the budget spans the whole turn, it can be larger than `max_tokens`. The ceiling in this case is the model's context window, and a value above it returns a 400 error.